**Which IAM role should the Google Cloud identity behind my self-hosted sandbox worker get? Do I need to combine several?**

One role is enough. On Claude Models on Google Cloud (Anthropic managed), grant `roles/claude.user` on the project to the Google Cloud identity that your Claude Managed Agents (beta) worker uses. That role contains every permission a worker needs.

The worker is the process you write to claim sessions from a self-hosted environment's queue and run the agent's tool calls locally. Since those tool calls execute on your infrastructure, you must also keep the worker's Google Cloud credentials where tool calls can't reach them.